**Q: My C# project still sends the `files-api-2025-04-14` beta header for uploads to Claude. Is that still how it's done?**

No. The Claude Files API has left beta, so the header is no longer part of the normal call. In the Anthropic C# SDK you reach the feature through `client.Files` and send no beta header at all. The one condition is the SDK version: this path needs release 12.41.0 or later, so check which version your project uses before changing any code. Existing code that sends `files-api-2025-04-14` can be migrated off that header and onto `client.Files`.